# Design note: adding a second Claude model to an agent service

**Precondition.** No second model goes in until the current one is tuned. We sweep effort on it, since most workloads stop at that step. Should a gap remain, we price the stronger model by itself at low effort.

**Option A: orchestrator.** A frontier model owns the loop, doing the planning, dispatching and synthesis while it delegates the bulk work. This suits jobs that split across genuinely independent files, documents or cases, particularly jobs too large for one context window. Frontier spend grows with coordination difficulty.

**Option B: advisor.** A smaller executor model owns the loop and consults a stronger model on demand. How it is enabled depends on the surface:

| Surface | How to enable |
| --- | --- |
| Claude API request | Add the advisor tool, a beta feature |
| Claude Managed Agents | Give the session an advisor |
| Claude Code | Escalate hard decisions with the advisor tool |

**Fixed overhead of option B.** Each request carries roughly 1,000 prompt tokens of tool definition whether or not a consultation occurs. Our multi-turn loops can use prompt caching, which bills the definition at the cache-read price once the first request is done. The overhead weighs most on short jobs that finish in a single request.

**Monitoring for option B.** We log the consult rate, meaning how often the executor calls the advisor. If it is low, we add a system prompt requesting consultations and measure again, knowing that the suggested prompt showed no clear effect for Claude Sonnet 5.5 on 20 SWE-bench Pro problems. If the rate collapses after an effort reduction, we restore the executor's effort.